**Q: When quote-build finishes, how do I tell which part is safe to send?**

The quote-build skill in Anthropic's Claude for Manufacturing plugin assembles two delimited documents. The customer-facing quote, in the plant's template, sits between these markers:

```
=== CUSTOMER QUOTE — SENDABLE ===
…the quote, and only the quote…
=== END ===
```

The internal cost-basis sheet, which the estimator keeps and defends, has its own pair:

```
=== INTERNAL COST SHEET — NOT FOR CUSTOMER ===
=== END ===
```

Both are explicit so that neither can be mistaken for the other. Notes to the estimator that belong to neither document go outside both blocks, and narrative cost prose with no delimiter does not count as a cost sheet.